**The script exists, but Claude Code can't find it**

Lena, a game developer, keeps a validation script in her repository and has Claude Code run it before tool calls. It works from her terminal, but the transcript reports "command not found". She has been adding layers of quotes and backslashes to the command in her settings file without success.

The setup is a Claude Code hook, a user-defined command that runs at a lifecycle event. For a "command not found" error, reference the script with an absolute path or with `${CLAUDE_PROJECT_DIR}`. To avoid shell quoting entirely, add `"args": []` to the hook. That switches the hook to exec form, which spawns the script directly without a shell. Lena's hook entry, using an absolute path, becomes:

```json
{
  "type": "command",
  "command": "/home/lena/game/my-hook.sh",
  "args": []
}
```